A primary care nurse's note tells the patient to come back if chest pain develops. An integration developer converting such notes to FHIR wonders where this belongs, since the chest pain is neither happening now nor part of the past. The clinical-note-extract skill in Anthropic's anthropics/healthcare repository has a label for findings of this kind: its `temporality` axis includes `hypothetical` alongside `current` and `historical`.

According to the skill, `temporality: hypothetical` has no native FHIR field. The values `current` and `historical` map to `active` and `inactive` in `Condition.clinicalStatus`, but `hypothetical` has no counterpart there. The skill's FHIR export gives two options for it: omit it, or use a `RiskAssessment` resource. For the developer's chest pain example, the choice is between those two.